Two pieces of an incoming HTTP request are needed to verify a Claude Managed Agents webhook in PHP: the unparsed body, read with `file_get_contents('php://input')`, and the headers, read with `getallheaders()`. From these the Claude PHP SDK validates the signature using `ANTHROPIC_WEBHOOK_SIGNING_KEY`. The outcome is either a typed event object or a thrown `Anthropic\Core\Exceptions\WebhookException`, so the handler should be ready for both. The beta method doing this work is `unwrap` on `$client->beta->webhooks`.

```php
$rawBody = file_get_contents('php://input');
$headers = getallheaders();
$event = $client->beta->webhooks->unwrap($rawBody, $headers);
```